A shipping clerk at a pump manufacturer pulls last month's shipments and sees one date written with hyphens and another written as a run of eight digits, both on the same row. A time column reads `1600`, and he is unsure whether that is a quantity or a clock reading.

His plant's ERP system is Infor M3, and the ERP connector file in the Claude for Manufacturing plugin describes this behaviour. M3 returns dates in two formats: `YYYYMMDD`, as in `20261015`, and `YYYY-MM-DD`, as in `2026-10-15`. The two can appear within a single record, and shipment records carry one date of each kind. The plugin's skills are therefore instructed to read both formats. A time value such as `1600` stands for 16:00, so the clerk's figure is four in the afternoon.